**My handler keys on status plus `error.type`, but different problems land in one bucket. What else can I use?**

A few Claude Compliance API responses do share both values, so add a third level. Check `error.details.error_code` first: when the response carries that code, it identifies the case. When it is absent, the message is what separates the responses.

Two 400 responses of type `invalid_request_error` illustrate this. One carries the code `api_key_not_restricted_to_organization` and calls for a new key. Another says "Compliance API is not enabled for this organization" and calls for enabling the API. In Python, with `body` as the parsed JSON, read the field defensively:

```python
code = body["error"].get("details", {}).get("error_code")
```

Keep message matching as the fallback only, because messages might be reworded over time.